**Draining buckets with removed roles: don't select them yet**

A **Draining** bucket, meaning one that a workspace used before and none uses now, isn't always checked when you select it again in Enterprise Frontier Safeguards (EFS, beta). On Claude Platform on AWS, or when the bucket's IAM roles have fixed names, Anthropic skips the check before the save. The save can then succeed although Anthropic can't write to the Amazon S3 bucket. After removing a bucket's roles, keep it unselected in every workspace until the roles are back.